An early-stage tech startup that wants its accounting available in Claude, and that may move to NetSuite later on, matches the audience named by one Claude marketplace plugin. According to its listing, the plugin was built for companies at that stage and offers a path to NetSuite as the business grows. Its name is QuickStart, described there as "AI-powered accounting".